# Worked example: one freelancer's Claude dashboard across two months

**November: the first build.** A freelancer uploads an invoice file to Claude. Each row has a date, a client name, a project description and the amount invoiced. She asks for a cleaner version with a dashboard, a summary view tailored to her business. Claude produces a spreadsheet that shows total income, breaks it down by month and ranks clients by how much each has paid.

**Looking at the result.** In the chat she sees a preview with only the basic data structure. She downloads the file and opens it, because the typography, formatting, frozen headers, clickable column filters and small trend charts appear only there.

**A refinement.** Scanning the invoices, she wants to know which unpaid ones are getting old. Nothing has to be rebuilt from scratch, since Claude accepts follow-up requests for calculations, extra tabs or new features. She writes:

> Add a column showing how many days it's been since each invoice. I want to see which pending payments are aging.

**December: new data arrives.** A month later she has fresh invoices. She uploads two things together, the existing dashboard file and the new invoice records, and writes:

> Here's my dashboard from last month and my new December invoices. Can you add the new data and update the monthly totals?

Claude adds the December records to the dashboard and keeps the formatting and features that the file already had. To check the updated version, she again opens the downloaded file rather than relying on the chat preview.